The buffered event and `span.model_request_end` are the two signals that finish a preview in Claude Managed Agents event deltas (beta), the feature that shows agent text while it is generated. A buffered event whose `id` matches the preview supplies the finished content and replaces it. `span.model_request_end` covers what is left: any preview still unreconciled at that point receives no further deltas and should be closed. Both need handling, since a turn that errors or is interrupted might never deliver the buffered event, while the span event arrives regardless.